The office manager of a small architecture studio wants twelve Macs running Claude Desktop on 3P to reach the Claude API without each architect signing in. Her plan is to reuse a key from the Console workspace where a developer uploads project files.

The setting she needs is `inferenceAnthropicApiKey`, a string key available since Claude Desktop 1.8089.0 and labeled **Claude API key**. It holds a static key for the Claude API when `inferenceProvider` is `anthropic`.

Reusing that key is the mistake. A static key ends up on every device, and any API key belonging to a Console workspace can access the files uploaded to that workspace. She should create a fresh key in a workspace that serves no other purpose. To use browser sign-in or a helper script instead, she would change **Credential kind**.